The audit trail of the commerce-agents merchant agent (GitHub repository anthropics/commerce-agents) consists of applied and discarded changes, which can still be queried afterward. Every entry carries the operator from `MerchantSessionContext.operator`, and in production the host works that value out from its authentication. Some systems do not support every change kind. In that situation the tool is not removed from the registered set; the executor passes along an exception from `merchant_agent/changes.py` called `ChangeNotApplicable`.